Organization-wide access to Claude, training run in-house, and shared Claude skills built by the IT team make up one nonprofit's described approach to AI. Its stated belief is that the best way to harness AI for good is to use it, constantly testing and learning what works and what doesn't. That organization, quoted on Anthropic's Claude for Nonprofits page, is Braven.